Claude Code hooks, which are commands that always run at chosen points in Claude Code's lifecycle, have four common uses. They auto-format files after edits. They log all executed commands for compliance. They block dangerous operations, such as modifying production files. They also send you a notification when Claude finishes a task. All four jobs depend on the command running every time, which hooks guarantee.